**Why Claude Desktop blocks use and relaunches after a configuration change**

A new inference credential or a changed local server in `managedMcpServers`, sent by the organization's bootstrap server, reaches Claude Desktop only through a restart, as did the model list before version 20.12914.0. The app prompts the user first. From 1.40609.0, postponing is allowed for a limited period; once it ends, further use is blocked, and two minutes without keyboard or pointer input or a running Claude task trigger an automatic relaunch (which 20.12914.0 or later can delay for unfinished work). That period, 24 hours unless changed, is `relaunchEnforcementHours`.